`organization_type_not_supported` is an error code that the List Spend Limits endpoint of the Claude API, `GET /v1/organizations/spend_limits`, can return. It comes with HTTP status 400, and it is the value of `error.details.error_code` in the response body. The endpoint can also return the general HTTP errors, as any method can. List Spend Limits is in beta, and its requests must send `spend-limit-reads-2026-09-26` in the `anthropic-beta` header.